**My OAuth app says "Test users only." Anything to do before I deploy?**

I'm about to push connector sign-up changes for signing in with Claude (beta) to the authorization server that my listing uses.

**Answer:** Yes. When **Who can link** on the **Settings** tab of your live server's OAuth app reads **Test users only**, handle three things ahead of the deploy. First, put the email address of the Claude account you'll test with on the **Test users** list. Second, display the Claude sign-in button only to your test users, for example by checking a cookie. If you skip that, every visitor to your login page sees a button that fails for them. Third, confirm that your login page recognizes the browser you'll use as belonging to a tester.